**Fine to put `create` calls in Rust if I'm careful? What does "careful" mean here?**

*Solo project on Claude Managed Agents. I know files plus `ant apply` is the suggested route, but my provisioning has to happen in code.*

Creating resources from Rust is the fallback to syncing version-controlled files with `ant apply`, and it comes with two rules. Run the beta `create` calls during setup, and store the IDs they return, since agents are persistent and are referenced by ID afterwards. Each ID comes from the response's `.id` field:

```rust
// env_params: EnvironmentCreateParams, agent_params: AgentCreateParams
let environment_id = client.beta().environments().create(env_params).await?.id;
let agent_id = client.beta().agents().create(agent_params).await?.id;
```

Save `environment_id` and `agent_id` somewhere your later code can read them, and reuse them there instead of calling `create` again.